Claude Managed Agents puts Anthropic in charge of hosting the runtime, tool execution (running the tools an agent uses), and the agent loop, so the developer hosts none of those three pieces. Claude has two other build paths, the Messages API and the Claude Agent SDK, and each leaves more of the implementation with the developer. On the Messages API the developer writes the loop and runs tools and infrastructure, while the Claude Agent SDK supplies the loop and tool execution inside a process the developer operates.